**Works on the laptop, fails on the shelf**

Viktor, a home-automation hobbyist, wrote a Model Context Protocol (MCP) server with OAuth sign-in. It worked from Claude Code while everything ran at `localhost`. He moved it to a small computer on his home network, served over plain `http://`, and now sign-in fails.

Claude Code v2.1.323 or later uses the v2 MCP client runtime. Outside compatibility mode (started with `MCP_SDK_GENERATION=v1`), that runtime sends MCP OAuth credentials only to a token endpoint that is served over HTTPS or located at one of these hosts:

- `localhost`
- `*.localhost`
- `127.0.0.1`
- `::1`

Sign-in fails for a token endpoint using `http://` anywhere else, including a device on the local network. Viktor can serve the token endpoint over HTTPS. Compatibility mode would allow plain `http://`, but his credentials could then cross the network unencrypted.